Playtest feedback at an indie game studio is collected through an in-game form and joined into one long string by a Java service. To get it onto Claude Platform, the service writes a temporary text file purely so that it has something to upload.

That detour isn't needed, because the Anthropic Java SDK can upload bytes held in memory. Wrap them in a `java.io.ByteArrayInputStream` and pass it to `value(...)` on the builder of `MultipartField`, the class through which the SDK accepts files. Add a filename and a content type:

```java
FileUploadParams params = FileUploadParams.builder()
    .file(
        MultipartField.<InputStream>builder()
            .value(new ByteArrayInputStream("content".getBytes()))
            .filename("document.txt")
            .contentType("text/plain")
            .build()
    )
    .build();

FileMetadata fileMetadata = client.files().upload(params);
```

In the studio's service, the feedback string takes the place of `"content"`. The type `text/plain` matches the text, and the upload returns a `FileMetadata`.